**Keeping Claude away from one connector's tools**

An organization on Claude for Government may allow Auto mode yet want Claude to stay out of a particular connector that an administrator added. Turning Auto mode off just for that connector is not an option. The workable step is to block the connector's tools by switching them off on the Config page, under that connector's **Tool policy**.